"zoomSdk redeclaration" is a common Zoom Apps SDK failure that occurs when the SDK is loaded from the CDN, according to the forum checklist in the Zoom plugin for Claude. The CDN build already defines `window.zoomSdk`, so an app that writes `let zoomSdk = ...` declares the name a second time. The checklist's answer pattern offers two options: switch to an NPM import, or reference the existing object under another variable name.

```js
const sdk = window.zoomSdk
```